`max_usd_per_pr` sets the spending limit that Claude's PR Steward applies to each pull request from a listed bot. The key goes under `steward:` in `.claude/skills/steward/SKILL.md` and takes a number from 5 to 50. Without it, the limit is $10. The limit covers all of PR Steward's sessions on that pull request. A change can take up to five minutes to apply, and it reaches a pull request the next time PR Steward starts on it.

```yaml
steward:
  bot_authors: ["bot:renovate"]
  max_usd_per_pr: 10
```